A video editor named Lena has a utility on her Mac that reacts to a double tap of the Option key. Since she set up Claude Desktop, the same gesture is also meant to call up Claude, so the two collide. Her workaround has been to quit one app whenever she needs the other.

She can keep both running by changing the key. The gesture is the default quick access shortcut for quick entry, the Claude Desktop on Mac feature that opens a text box for Claude from any app. Lena opens Claude Desktop, goes to **Settings > Desktop app** (or **Settings > System**, under **This computer**, in the older Settings layout) and finds **Quick access shortcut**. She can choose Option + Space, or create a custom keyboard shortcut that doesn't conflict with her other applications.